A marketing agency is moving its staff to Claude Desktop on a third-party (3P) deployment. Copywriters have been pasting old Claude.ai conversations into new chats by hand, and the IT manager wants everyone nudged toward a proper transfer.

The key is `claudeAiImport`, an object available since version 1.10628.0. It lets users import Claude.ai chats and projects, and earlier Claude sessions on the device. It has five child attributes: `enabled`, `allowedOrganizationUuids`, `automatic3pImport`, `exportEnabled`, and `bannerBehavior`.

The nudge comes from `bannerBehavior`, which controls the prompt to import on a new chat or task. It takes `off`, `detect`, or `show`. The default, `detect`, prompts if earlier Claude sessions are found, and `show` always prompts. The prompt appears only if import is enabled.

```json
{ "claudeAiImport": { "enabled": true, "bannerBehavior": "show" } }
```